Version 1.2.0 of the `ant` CLI, Anthropic's command-line tool from the anthropics/anthropic-cli repository, was released on 2026-04-16. It added API support for three things: the `claude-opus-4-7` model, token budgets and `user_profiles`. The same release also let the CLI alias parameters in data with `x-stainless-cli-data-alias`.